# Design note: the listeners of the MCP Inspector web backend

The MCP Inspector's web backend serves the UI and its MCP Apps support from separate listeners, each configured by its own environment variables.

| Listener | Port variable | Default port | Public address variable |
| - | - | - | - |
| Web UI | `CLIENT_PORT` | `6274` | `MCP_WEBHOOK_PUBLIC_ADDRESS` (webhook route) |
| MCP Apps sandbox | `MCP_SANDBOX_PORT` | `6275` | `MCP_SANDBOX_FULL_ADDRESS` |
| App origin | `MCP_APP_ORIGIN_PORT` | `6278` | `MCP_APP_ORIGIN_FULL_ADDRESS` |

The app-origin server exists for MCP Apps that declare `_meta.ui.domain`. Both MCP Apps port variables accept `0`, which leaves the choice of port to the operating system. `SERVER_PORT`, the proxy port in v1, now matters only as the sandbox port when `MCP_SANDBOX_PORT` is unset or invalid.

Behind a reverse proxy, the two `_FULL_ADDRESS` variables supply the outward-facing locations. One is the public URL of the sandbox proxy, and the other is the public origin from which `_meta.ui.domain` app documents are served.

The Events webhook receiver has no listener of its own. It is the route `POST /webhooks/events` on the UI listener, and its default address, `http://<bind host>:<CLIENT_PORT>/webhooks/events`, is usually out of reach for a remote server. `MCP_WEBHOOK_PUBLIC_ADDRESS` should therefore name a tunnel or reverse proxy that you run. The path is added automatically unless the value already ends with it.

TLS is uneven across the three. `INSPECTOR_TLS_KEY_PATH` and `INSPECTOR_TLS_CERT_PATH` apply to the UI listener alone, leaving the sandbox and app-origin listeners on `http`. With both variables set, the Inspector CLI's `--print-handoff` flag produces an `https://` deep link.